**With agent teams in Claude Code, I still have to call `TeamCreate` before spawning teammates, right?**

No. Claude Code 2.1.178 removed both the `TeamCreate` and `TeamDelete` tools. Every session now has one implicit team, provided this environment variable is set:

```bash
CLAUDE_CODE_EXPERIMENTAL_AGENT_TEAMS=1
```

With it in place, teammates are spawned directly through the Agent tool's `name` parameter, and no setup step comes first. Existing calls that pass `team_name` to the Agent tool are still accepted, but since 2.1.178 that parameter is ignored.